Kofi maintains build tooling and has written his delivery code twice: once for Claude's answers and once for approval prompts. He is building a Claude Code channel in TypeScript, an MCP server that connects outside systems to a Claude Code session. One function can carry both kinds of message.

In the `webhook.ts` example channel, the `reply` tool handler (called by Claude) and the permission request notification handler (called by Claude Code when a dialog opens) both call `send()`. It broadcasts to every listener on `/events`, an SSE stream that the server holds open:

```ts
const listeners = new Set<(chunk: string) => void>()
function send(text: string) {
  const chunk = text.split('\n').map(l => `data: ${l}\n`).join('') + '\n'
  for (const emit of listeners) emit(chunk)
}
```

A real bridge would POST to the chat platform there instead. Channels are in research preview; Team and Enterprise organizations must explicitly enable them.